**Forum thread: "Claude asks for MUG-7 and then my script just exits"**

*Question.* I'm following Anthropic's inventory agent tutorial with the Python SDK, `claude-opus-5-6`, adaptive thinking and a `get_record` tool. My `send()` calls `client.messages.create` and prints the blocks. The last line I get is `[tool_use] MUG-7`, and the stock question is never answered. My function:

```python
def ask(question: str) -> None:
    messages.append({"role": "user", "content": question})
    send()
```

*Accepted answer.* That matches the tutorial's first version of `ask()`, which makes one request and is meant to stop at the tool call. Claude can't finish until it receives the record. The second version puts `send()` inside `while True`:

```python
while True:
    response = send()
    messages.append({"role": "assistant", "content": response.content})
    if response.stop_reason != "tool_use":
        break
    results: list[ToolResultBlockParam] = [
        {
            "type": "tool_result",
            "tool_use_id": block.id,
            "content": RECORDS.get(str(block.input["id"]), "Not found"),
        }
        for block in response.content
        if block.type == "tool_use"
    ]
    messages.append({"role": "user", "content": results})
```

`RECORDS` is your dictionary of product and supplier records. Watch three details when you copy this.

Hand `response.content` back as it arrived, and place it before the tool result. A loop that alters thinking blocks or reconstructs them gets a 400 error from the Claude API.

Keep the append above the `stop_reason` test. The loop continues only while the reason is `"tool_use"`, and with this order the final response is saved before `break` runs.

Give each result the `id` of its own call in `tool_use_id`, and collect all results from one response into a single `"user"` message. The list comprehension does both.